Halfway through a study evening, a third-year law student notices that one practice question came clean, another carried a warning, and for a third topic she got no question. She wonders what decides the difference.

In the law-student plugin of Anthropic's claude-for-legal repository, the `bar-prep-questions` skill gives Claude three confidence levels:

- **Confident:** the rule is black-letter in the subject, so Claude writes the question normally.
- **Uncertain:** the rule varies by jurisdiction, is a minority rule, or may not be exactly right. Claude flags it inline with `[UNCERTAIN: specific reason]` and tells her to verify against her prep course materials before relying on the question.
- **Don't know:** Claude does not invent a question and says, "I don't have a reliable rule for this area; skip or use your prep course."

The skill reasons that a wrong rule stated confidently is worse than no question.